To reduce slips in a generated function or a calculated total, end the prompt by having Claude compare its result with criteria that you state. For a date-parsing task on Claude Sonnet 4.6, the last line might read:

```text
Before you finish, verify your answer against the leap-year test cases above.
```

This reliably catches errors on current Claude models, most of all in code and math, and it is known as asking Claude to self-check. Claude Opus 5 is the exception. It already verifies well, and the instruction can push it into over-verification, which costs extra tokens and time, so remove the line for that model.